**Technical briefing: how Respiro was engineered**

**Product.** Respiro, created by Kostiantyn Vlasenko for the Built With Opus 4.6 Claude Code Hackathon, is an iOS app for science-backed stress management. It picks up stress signals from a user's personal devices in real time. When help is needed most, it offers a guided mindful breathing exercise such as box breathing. The details here come from Anthropic's May 1, 2026 profile of Vlasenko.

**Research.** Vlasenko used Claude to investigate two questions: how agent systems work, and which Apple APIs could feed the logic that detects stress.

**Agent architecture.** He then had Claude help build a multi-agent setup in which specialized agents ran in parallel across different modules. The roles included:

- a TCA architect agent
- a Swift developer agent
- a Metal specialist
- a code reviewer

**Change of framework.** The first MVP, or minimum viable product, was based on React Native. Vlasenko lacked an Android phone for testing, which made that version problematic. Using Claude Code, he rewrote Respiro from scratch in Swift within a few hours.

**Services and release.** Sentry handled logging and Amplitude handled analytics. Vlasenko set up both with the approach he used for the Apple Developer Program, where Claude guided him step by step and he sent a screenshot whenever he got stuck.

**Reported reliability.** Vlasenko said that "99 percent of the time Claude got it on the first try" on these setups. That figure is his own account. The remaining cases, he said, called for a clearer, refined prompt and a few more tries.